Two chores land on a furniture retailer's developer. A colleague archived the returns agent in the Claude Console by mistake, so deploys now exit with `refusing to apply`. Separately, a holiday agent is still around although its file was deleted.

`ant apply`, the `ant` CLI command (1.30.0 or later) that manages Claude API resources from files, has a different flag for each.

`--force` applies even where a resource was changed, archived or deleted outside the files, overwriting the edit or creating a replacement. Check first that nobody made other changes, because those get overwritten too. The flag doesn't unpause a paused deployment.

`--prune` removes resources that are in the lockfile, `claude-lock.json`, but that no file declares any more. Removal means archiving, or deletion for a skill.

```bash
ant apply --force   # the archived agent
ant apply --prune   # the leftover agent
```